An on-call engineer at a travel company is rolling a faulty Plugin back at night. The request returns HTTP 503, and his script, which treats every failure as final, marks the older build as rejected and stops.

The script drew the wrong conclusion. In a Claude Enterprise organization with content scanning enabled, the Update Plugin endpoint of the Claude Plugins API (`POST /v1/organizations/plugins/{plugin_id}`) looks at a version's scan outcome before serving that version to members. If the outcome cannot be read at that moment, the request fails with a retryable 503. Sending the same request again is the right response.

A rejected version looks different: HTTP 400 with `error_code` `scan_failed`. A scan that is still running gives a 409 with `scan_pending`. When the retry succeeds, the served version is pinned, and pinning cannot currently be undone.